Before recording a screencast for her students, a programming teacher named Hana wants the Claude Desktop app's Code tab back to its standard look. It currently shows a cream palette she added last month.

That palette comes from a Claude Code mod, a plugin that sets the Code tab's colors. Order matters when removing it, because a mod that's still on can set its colors again.

1. Turn off the mod. Hana saved hers under `~/.claude/skills/`, so she moves its directory somewhere outside that folder.
2. Start a new local session in the Code tab.
3. If the colors are still there, open **Settings** from the Code tab, search for `code appearance`, open the result, and select **Remove colors**.

The third step is needed only when the colors outlast the new session.